Two routes exist for bringing a Claude Managed Agents (beta) agent or environment into being: calling create methods from application code, for example with the Anthropic Java SDK, or describing the resources in files held under version control. The file-based route is the recommended one, while in-code creation is for when provisioning must be programmatic. With files, the Java application is left to start sessions using the stored agent ID. The Anthropic CLI command that syncs those files is `ant apply`.